Every release, a tester at a CAD plug-in company clicks through the desktop app, checks the web dashboard, runs a few terminal commands and edits a results file. A developer wants Claude to take over that routine, keep notes between runs and look up vendor announcements online. The company calls Claude through Claude Models on Google Cloud (Google managed), which Google operates as part of Agent Platform.

Tool use is supported on this offering, and six named tools match the job: the computer use tool for the desktop app, the browser use tool for the dashboard, the Bash tool for commands, the text editor tool for the file, the memory tool for notes and the web search tool for announcements. The design should avoid code execution, web fetch and advisor, because Claude Models on Google Cloud (Google managed) doesn't support those three server-side tools.